**My repo has a few symlinks, and after a rewind from my TypeScript Agent SDK app some of them looked untouched. Can the result tell me whether paths were left alone?**

Yes. `rewindFiles()` gives you a `RewindFilesResult`, and its `skippedLinks` field is a number counting the tracked paths that the rewind skipped for link safety. Symlinks are one example of such a path.

```typescript
function report(result: RewindFilesResult) {
  if (result.skippedLinks) {
    console.log(`${result.skippedLinks} tracked paths skipped for link safety`);
  }
}
```

You get a count from this field, not a list of names. It's optional in the type and needs Claude Code v2.1.216 or later. Since the SDK's patch number tracks the Claude Code version it bundles, that corresponds to Agent SDK v0.3.216 or later.